**Where the thinking binding controls beta is offered**

The beta `thinking-binding-controls-2026-08-01` turns on `thinking.block_binding.prefix_mismatch_behavior`, the setting for `thinking` blocks that fail the history-editing check after the system prompt, tools or earlier messages changed. Support by platform:

| Platform | Status |
| --- | --- |
| Claude API | Available |
| Claude Platform on AWS | Available |
| Bedrock | Available |
| Vertex | Available |
| Foundry | Unconfirmed |

A request that includes the field without the beta header gets a 400 ending `block_binding: Extra inputs are not permitted`.